The `start` skill in Anthropic's bio-research plugin opens by having Claude display a welcome message. That message introduces the plugin as an AI-powered research assistant for the life sciences and names three things it combines. The exact text is:

```
Bio-Research Plugin

Your AI-powered research assistant for the life sciences. This plugin brings
together literature search, data analysis pipelines,
and scientific strategy — all in one place.
```

Displaying it is Step 1 of the skill's five-step orientation.